Three museums have tried an audio-tour script writer for a month, each paying for Claude usage through its own account. The developer now wants any eligible institution to connect and is hunting for a submission form. Her organization has invoiced billing, meaning that Anthropic invoices it for API usage and it buys no prepaid credits.

For a Linked billing app (Claude Platform's OAuth feature for linking customers' organizations, in beta on the Claude API), publishing under invoiced billing takes two clicks in the Claude Console:

1. Click **Publish app**.
2. In the dialog box that opens, click **Publish app** again.

She needs the Admin role in her organization, and the app's client authentication has to be set up first. No Anthropic review follows, so the app is live once she confirms. Any eligible customer can link from then on, and setting a spend cap becomes optional for them.